**Q: I assumed `ant apply` would load my Slack and GitHub tokens into the vault along with everything else in the Daily brief quickstart. Doesn't it?**

No. `ant apply` manages the Claude Managed Agents vault container, the resource that holds credentials, but never its contents. In the Daily brief quickstart (anthropics/claude-quickstarts), the script `agents/setup.sh` fills that gap. It adds the two credentials, the Slack bot token and the read-only GitHub token, with this command:

```
ant beta:vaults:credentials create
```

The script has a second job. It writes the vault's ID into the `vault_ids` field of `deployment.md`. That step is needed because a deployment takes vault IDs, not a reference to a file such as `vault.yaml`.